A yoga studio owner has footage on her phone and no sense of how to phrase an editing request to an AI assistant. The Descript plugin listing for Claude gives four prompts under "Try asking," each written in everyday language:

- "Remove the ums and long pauses, then cut this to 3 minutes."
- "Find the three best moments in this interview and make vertical clips with captions."
- "Make a 30-second promo from my footage, with music and b-roll."
- "Add Spanish subtitles and export the SRT file."

The third fits her goal of advertising a new class. All four describe the finished result, and each combines more than one element, such as cleanup with a target length.